An independent data consultant with a verified Ultra account listens to a colleague describe how one of the Fable 5.2 launch top-ups cleared both her weekly Fable usage and her five-hour window. He wonders which of those effects he would see himself.

A Fable limit reset, part of the Claude Fable 5.2 launch offers that start November 9, 2026, normally does two things. It gives back the weekly-limit usage spent on Fable models, and it refills the five-hour limit if the account has one. Verified Ultra accounts don't have a five-hour limit, so for him a reset affects only the weekly limit.

In practice, his reset returns what he spent on Fable 5.2, Fable 5.1, or Fable 5, and his usage of other Claude models stays counted. Resets on Ultra plans expire on March 8, 2027 at 11:59 pm PT.